**The Disconnect control in Claude Tag**

`Disconnect`, found under `Connected workspaces` on the Slack page's `General` tab, is the largest deletion control in Claude Tag (Claude in Slack, on Team and Enterprise plans). Disconnecting a workspace deletes its sessions and transcripts, memory, channel routines, published artifacts, scopes and members' account links. Only an Owner can do it. It doesn't reach the pages, tickets and pull requests Claude Tag created in connected tools. Those live in the tools, and you must clean them up yourself.